**Q: How can I prove every agent actually saw the elapsed-time line, rather than trusting that it did?**

Read it from the run's own log. The Claude Cookbook Python notebook "Multi-agent teams under latency pressure and budgets" (September 18, 2026) includes deterministic readers for the dict that `run_team` returns:

```python
show_first_prompts(result)
show_clock_lines(result)
```

`show_first_prompts` prints the first message that the lead and the first helper received, each with the clock line that followed it. Under latency pressure, the time-matters sentence ends both messages.

`show_clock_lines` lists each agent's clock lines in order, such as `[elapsed 0s] -> [elapsed 4s]`. A helper's first line should be the team's elapsed time, not `0s`. If there were no clock lines, it prints "No agent was shown a clock in this run."